The Model Context Protocol (MCP), in specification version 2026-07-28, is made of seven components that work together. The Base Protocol holds the core JSON-RPC message types. Versioning and Compatibility covers protocol version negotiation, extension negotiation and interoperability with earlier revisions. Message Patterns include request and response, multi round-trip requests (MRTR), and subscribe and notify. Authorization is the authentication and authorization framework for HTTP-based transports. Server Features are resources, prompts and tools. Client Features provide elicitation, with sampling and root directory lists deprecated. Utilities handle cross-cutting concerns like argument completion and pagination, with logging deprecated.